**Client, internal and court modes compared**

The `status` skill of the legal-clinic plugin, found in Anthropic's anthropics/claude-for-legal repository on GitHub, builds a case status summary from a clinic's case notes. It has three modes, one per audience, and all three draw on identical facts. What separates them is how those facts are framed and how deeply they are treated.

| Mode | Reader | Register | Contents |
|---|---|---|---|
| `client` | The client | Plain language | What has happened since the last contact, what comes next and when, what the client must do (if anything), how to reach the clinic |
| `internal` | The supervising professor | Written for a reader who knows the law | Procedural posture, work done since the last check-in, upcoming deadlines and hearings, issues needing professor input, the student's assessment |
| `court` | A judge or clerk | Formal, in caption format per local rules | Brief procedural history, current status of discovery, motions or settlement, outstanding matters, proposed next steps or scheduling |

Each mode looks both backward and forward, but in its own terms. The client letter reports events since the client last heard from the clinic, the internal report lists what has been done since the last check-in with the professor, and the court report gives a short procedural history. For what lies ahead, the internal version lays out deadlines and hearings in a table with columns for the date, what is due and the date by which action is needed, while the court version proposes next steps or scheduling.

The occasion differs too. A court-mode document is often a status report that the court has ordered, or a statement submitted in advance of a status conference.